**Q: I'm new to this. My admin set up Microsoft Foundry for Claude Code and asked me to confirm that my Entra ID login went through. What am I looking for?**

A: Run `/status` in Claude Code and find the **Microsoft Foundry sign-in** row. It applies when your organization's Enterprise Admin Console has Claude Code sign developers in with in-app Entra ID sign-in, which is the second sign-in that you make with `/login`, or with `claude auth login --organization-gateway` in a terminal if you use VS Code.

After a successful sign-in, the row shows `signed in` and `login.microsoftonline.com`. Your Microsoft Entra ID account also appears there if Microsoft's access token names the account, so the account isn't always shown.